Before giving his Windows PC to his daughter, Gerald, a retired accountant who scripts spreadsheets as a hobby, wants his Claude Code preferences and past sessions wiped. Claude Code's settings and cached data can be removed in Windows PowerShell:

```powershell
# Remove user settings and state
Remove-Item -Path "$env:USERPROFILE\.claude" -Recurse -Force
Remove-Item -Path "$env:USERPROFILE\.claude.json" -Force

# Remove project-specific settings (run from your project directory)
Remove-Item -Path ".claude" -Recurse -Force
Remove-Item -Path ".mcp.json" -Force
```

The first two commands target his user profile. For the last two, he changes into the project directory first.

Running them deletes all settings, allowed tools, MCP server configurations, and session history. For a complete removal, Gerald uninstalls the VS Code extension, the JetBrains plugin, and the Desktop app beforehand, because any of them would recreate the `.claude` directory.